**We're moving our coding agent from Anthropic's container to our own. How does the Git repo get into the sandbox now?**

Your orchestrator puts it there. In a Claude Managed Agents `cloud` environment, Anthropic mounts `file` and `github_repository` resources into the container for you. A `self_hosted` environment, where tools run on infrastructure you control, has no such mounting. The pattern is to pass pointers to the content in the session's metadata when you create it, through `sessions.create(metadata={...})`. Your orchestrator then follows those pointers and downloads the files or clones the repository before it dispatches the work, so the content is already present when the agent's tools start running.